**Background compaction, keep-tail compaction and the tool runner helper**

Background compaction runs the compaction request while the conversation carries on with its full history, then swaps in the summary on arrival. Keep-tail compaction summarizes the older turns and places the last few turns, word for word, after the summary. The tool runner compaction helper is a method on the SDK tool runner that sends the compaction request once the current turn and its tool calls finish. All three build on on-demand compaction in the Claude Messages API, where Claude summarizes earlier messages when the application asks.